Per-message effort is a beta feature of the Claude Messages API that changes the effort level partway through a conversation. A developer adds a message with `role: "system"`, empty `content` and the new level in `output_config.effort`, and leaves the request's top-level effort value alone. Only select models support it, and each platform has its own list: the Claude API lists ten models, for example, while Microsoft Foundry (hosted on Azure) lists five.

```python
{"role": "system", "content": [], "output_config": {"effort": "low"}}
```